Programmers at a film festival review the agent jobs that summarized each submission. Clicking the date column header to reverse the sort works on the first screen and shows an error on every later one.

The jobs are sessions in Claude Managed Agents (beta), listed by `GET /v1/sessions`. Its `order` query parameter sorts by creation time and takes `asc` or `desc`. The default is `desc`, newest first. The `page` cursor that marks a position in the list is opaque, and it encodes the `order` of the request that produced it. Reusing that cursor with a different `order` returns a 400 error, which is what happens on the later screens.

When the header is clicked, the app should discard its stored cursors and send a request without `page`, such as `GET /v1/sessions?order=asc`. Cursors from that response then work with `order=asc`.